**`CLAUDE_CODE_ENABLE_PROMPT_SUGGESTION=true` and usage limits**

`CLAUDE_CODE_ENABLE_PROMPT_SUGGESTION` is a Claude Code environment variable for prompt suggestions, the proposed next prompts shown after Claude responds. Set to `true`, it changes how Claude Code handles an account nearing its usage limit. Normally Claude Code skips suggestions when the account is close to or at that limit. With the variable set to `true`, this particular skip doesn't apply until the limit is actually reached.

```bash
export CLAUDE_CODE_ENABLE_PROMPT_SUGGESTION=true
```